Bouquet-card messages are flowing nicely from a florist's card-writing service, but the developer who set up keyless login last week sees an empty history of sign-ins. The service is meant to use Workload Identity Federation, exchanging a JWT-SVID (the short-lived token that Idira Secure Workload Access issues) for an Anthropic access token.

Claude replying while the Claude Console's **Authentication events** tab shows no exchange means that the Anthropic SDK authenticated with some other credential. Remove both of these variables from the workload's environment, not just one:

```bash
unset ANTHROPIC_API_KEY
unset ANTHROPIC_AUTH_TOKEN
```

Then run the call again. The federation setup is working once Claude replies and the tab also shows a successful exchange for that workload.